**How wide is the Opus-to-Haiku gap on long agreements?**

*Before I argue about models with my team, I'd like real dollar amounts. How far apart are Opus and Haiku on a big pile of subleases?*

Anthropic's published estimate covers 1,000 sublease agreements of 300,000 characters each. It comes to $556.00 USD on Claude Opus 5.5 and $61.75 USD on Claude Haiku 5.5. The Haiku figure already uses that model's long-prompt prices, because each prompt in the scenario is over 100,000 tokens. For Claude Opus 5.6, use the Opus 5.5 number as a guide: prices match, though token counts can differ. Neither total is a quote. Output length changes from one document to another and from run to run, so your cost might land elsewhere.